**"Open link" and "Full URL" in a view-only Claude Docs doc**

"Open link" is the button that opens a website in a new tab from a Claude Docs doc you can only view. It appears after you press Return (Enter on Windows) on a link to a website, which shows the address along with buttons to open or copy it. Press Return on "Open link" to go to the site. Focus may be on "Full URL" instead; one press of the Right arrow key moves it to "Open link."